**Found without a name match**

A search for "workspace" can reach a tool called `search_files`, although the word is nowhere in that name, when the tool's description reads "Search through files in the workspace". Argument names such as `query` or `file_types` count as searchable text too, along with any descriptions written for those arguments. This wider matching is how the Claude API's tool search tool works on Claude 4.5 and later models, and it holds whether the request declares the BM25 variant or the regex variant.